Writing a classification prompt, deploying it, evaluating the results and then improving them are the stages of getting Claude to sort customer support tickets through the Claude API. The prompt directs Claude to assign each ticket a class. Intent (what the customer is asking for) is one basis for that class, urgency is a second, and further criteria can be used as well. Anthropic covers this use case under the name ticket routing.